**What exactly is the "no-PHI record" people mention with Enterprise Frontier Safeguards, and how does an org end up with one?**

It's Anthropic's record that you confirmed an organization doesn't process protected health information (PHI). You give that confirmation in the Verification Portal (portal.anthropic.com), and creating or linking an organization there usually includes it. It matters for Enterprise Frontier Safeguards (EFS), in beta, because on Claude Platform accepting the terms grants access only to organizations without PHI.

Once the record exists, PHI stays out of the whole organization, and the organization can't turn on HIPAA readiness. Only Anthropic support can remove the record. Removal carries risk: it can end the organization's EFS access and make its API requests fail.